Someone working in Claude Desktop who wants to sign a document, redact it, transform it or otherwise process it can find a plugin for those four jobs on the Claude marketplace. The plugin uses Nutrient for the document work, and its marketplace page carries an "Add to Claude" link. The name to look for is Nutrient DWS.